The test for sign-up from your connector (signing in with Claude beta) runs three paths from the claude.ai test page. To sign up, click **Connect**, then **Continue with Claude**; expect the same pages as on your test server. Next, log out of your product, click **Test again**, then **Continue with Claude**. Finally, log out again, click **Test again**, choose **Use a different login**, and click the Claude sign-in button on your login page. Complete the connection each time. Both later paths should reach the original account.